**Review: a draft Slack tip for `#claude-code`**

An administrator adapted a message from Part 2 of Anthropic's Claude Code communications kit, the tips and tricks campaign of twenty ready-to-paste Slack or Teams posts built to drive feature activation after launch. This is the draft:

```
Tip 1 of 20 (read these in order)
Hi [team]. Claude Code has several models.
Choose one before you start, since you're stuck with it for the session.
```

**Comment 1: remove "read these in order."** The twenty messages stand alone and have no required sequence. You also don't have to send all of them. Drip one or two a week into `#claude-code`, or pick the five that match your team's gaps.

**Comment 2: `[team]` is still a placeholder.** Anything in square brackets must be replaced before sending.

**Comment 3: the last line is wrong.** Claude Code runs on the same models as the Claude app, and developers can change models mid-session by typing `/model`.

**Comment 4: name the default.** Readers need to hear that Sonnet is the recommended default. It is the right model for most tasks: everyday feature work, bug fixes, tests, documentation and code review.

**Comment 5: restore the pattern.** Every message in the campaign has a hook, the payoff, a "try it now" prompt and a docs link, and this draft has none of them. The kit's own version opens with the hook "Using Opus to fix a typo? Burning compute." Its try-it-now line tells readers to type `/model` and pick Sonnet if they haven't already, and it closes with a link to the model configuration docs.